**What can a second customer's install reuse?**

A company that makes scheduling software for dental labs has signed its second customer. To keep setup short, a developer plans to start another agent server but point it at the first customer's database and let the existing workers serve both.

That shortcut doesn't separate tenants in self-hosted Claude Managed Agents, where you run the server, database, and sandboxes yourself. A deployment for a new tenant, or for a different trust level, needs three things of its own:

- a database
- a server API key
- workers, the programs that take work from the server and run the agent's shell and file tools in sandboxes

One more item applies if the deployments use a secret manager, where the server keeps the secret of each new vault credential. The two deployments' secrets must be kept apart inside that service as well.